"Why does my cleanup log show a blank identifier after every delete?" asked a developer on a school-bus tracking app. That morning she had removed an old header from the tool that manages where Claude API traces go.

The header was `anthropic-beta: telemetry-destinations-2026-08-11`. Without it, the telemetry destinations API, which manages the OTLP endpoints that receive the Claude API's OpenTelemetry spans, returns new field names:

| With the beta header | Without it |
| --- | --- |
| `delivery_health.last_error` | `delivery_health.traces.last_error` |
| `delivery_health.last_success_at` | `delivery_health.traces.last_success_at` |
| `delivery_health.last_error_at` | `delivery_health.traces.last_error_at` |
| `id` in a delete response | `telemetry_destination_id` |

Her log line read `id` from the delete response and now needs `telemetry_destination_id`. The three health fields moved under `traces`, so any code that reports the last error or last success must follow the longer path. Requests that still send the header keep the beta's names.